The harbor office of a marina runs a message board for boat owners. Its part-time programmer already screens posts in groups with `claude-haiku-4-5-20251001` through the Claude API, but the staff receive a raw dump of braces and numbers that they can't act on.

Anthropic's batch content moderation example in Python shows a readable report. It iterates over `response_obj["violations"]`, where `response_obj` is the parsed JSON assessment of the submitted `user_comments` list, and prints three things per detected violation:

```python
for violation in response_obj["violations"]:
    print(f"""Comment: {user_comments[violation["id"]]}
Violated Categories: {", ".join(violation["categories"])}
Explanation: {violation["explanation"]}
""")
```

First comes the original comment, looked up by `id`, its position in the batch. Next is the `violation["categories"]` list joined with `", "` into one line. Last is `violation["explanation"]`, Claude's account of why the post is a violation.